`asyncio.to_thread` is what the chat loop of the Python client in the 2026-07-28 Model Context Protocol (MCP) client tutorial uses to read the user's query. Python's `input()` blocks until a line is entered, so the loop hands it to a worker thread and awaits the result. The event loop therefore stays free to service the connection to the MCP server while the user is typing.

```python
# input() blocks, so keep it off the event loop.
query = (await asyncio.to_thread(input, "\nQuery: ")).strip()
```